A sales coordinator at a coffee equipment brand has finished checking a wholesale order and now needs it confirmed and a detail on a record corrected. She would like to ask Claude to do both, but her manager worries that an assistant might skip the steps the team normally has to follow.

With the Fulfil connector, Claude does more than answer questions about Fulfil, the ERP the company runs on. It can confirm a sale, create or update a record, or move a document through its workflow, meaning the sequence of stages the document passes through. The connector's listing addresses the manager's concern: "Writes follow the same permissions and workflow rules as the Fulfil app." The coordinator can ask Claude to confirm the sale and update the record, and those changes are held to the rules that would apply in the app.